**Looking for your route names in the client log**

Seeing your own route names in the tunnel client's log is part of confirming that a Claude Enterprise MCP tunnel on Kubernetes has connected. A route name is the first part of a connector's hostname, like `docs` in `docs.abc123.tunnel.anthropic.com`. Query the gateway pods this way:

```bash
kubectl -n mcp-tunnel logs -l app.kubernetes.io/component=gateway -c tunnel-client --prefix --tail=-1 |
  grep -E "relay authenticated|at capacity"
```

The output must be free of `at capacity`. The names appear on the lines that report Anthropic's acceptance of the connect token, which read `relay authenticated`.